**`files.json` and the layout of an Artifact version ZIP**

`files.json` is the index inside a ZIP archive from the Claude Compliance API's `GET /v1/compliance/apps/code/artifacts/{artifact_id}/versions/{version_id}` with `multi_file_format=zip`. The archive has one top-level folder, named for the Artifact and version. That folder holds `files.json` and, under `files/`, the version's files that the archive includes. Because the index is written last, an archive should be treated as incomplete if it cannot be opened or has no `files.json` in its top-level folder.